Go programs reach Claude Platform on AWS through a subpackage of the Anthropic Go SDK module, fetched by running `go get github.com/anthropics/anthropic-sdk-go/v2`. The import path adds `/aws` to the module path:

```go
import anthropicaws "github.com/anthropics/anthropic-sdk-go/v2/aws"
```

Passing a context and an empty configuration struct to the constructor, `NewClient`, produces the client. The AWS region and workspace ID must still be available, through `AWS_REGION` and `ANTHROPIC_AWS_WORKSPACE_ID` in that case.

```go
anthropicaws.NewClient(ctx, anthropicaws.ClientConfig{})
```